A C# warehouse assistant loops over Claude's response blocks and compares each block's type with a string to spot tool calls. After the `Anthropic` package is upgraded to v13, the first version for API version `2026-10-21`, that comparison no longer matches the property's type.

A union class represents one of several variants. In v12, its `Type` property, such as `ContentBlock.Type` or `RawMessageStreamEvent.Type`, was a `JsonElement`. C# SDK v13 makes it an `ApiEnum<string, T>`, where `T` is a new enum with a member for each variant, such as `ContentBlockType`.

```csharp
// v12
if (block.Type.GetString() == "tool_use") { }

// v13
if (block.Type.Value() == ContentBlockType.ToolUse) { }
```

The assistant also logs each block's type as text. For that, `block.Type.Raw()` returns the string, and it does so even for a value that has no enum member in the installed SDK version.